**`--trust-workspace false` and blocking hooks**

`--trust-workspace false` makes a Claude Code self-hosted runner ignore a repository's hooks. If your runners use it and you depend on hooks that block tool calls, add those hooks to managed settings before updating to v2.1.345 or later. Put them in the runner image's managed settings file, and also in server-managed settings if you have them. Self-hosted environments are in public beta on Team and Enterprise plans.

```
--trust-workspace false
```